The classification recipe in the Claude cookbook offers two things to anyone classifying text with Claude, support tickets included: more example code and detailed guidance on evals (evaluations). Its address is https://platform.claude.com/cookbook/capabilities-classification-guide. The recipe also outlines in detail how to use a vector database and similarity search to retrieve the most relevant examples for a given query, an approach suited to highly variable tickets.